The **Claude Security** and **Claude Code** capabilities are both required for an organization member on a custom role to use Claude Security, Anthropic's codebase vulnerability scanner, available in beta on Enterprise plans. One capability without the other is not enough. While Claude Security remains in beta, the "All generally available" capability setting does not include it, so choosing that setting for a custom role doesn't give the role Claude Security.